**Which data source backed each validation**

An auditor of a prior authorization review may want to see who confirmed the provider and the codes. Three sources are named: the NPI MCP Connector verified the ordering provider, the ICD-10 MCP Connector validated the diagnosis codes and reported whether each is billable, and the CMS Physician Fee Schedule was used for the CPT/HCPCS procedure codes. Anthropic's Prior Authorization Review skill, from the anthropics/healthcare repository, records these results together in the Validation Checks portion of its audit justification document.